Board packets, funder updates and monthly reports are nonprofit deliverables that can assemble themselves, Anthropic says, once a build made a single time has been set to recur. The feature that does this is called scheduled tasks, and it is used with Cowork, Anthropic's name for Claude that accepts handed-off work and returns a finished output. How to apply it is taught in Anthropic's on-demand webinar "Cowork for Nonprofits."